Equal capability is enough, but an agent whose model outranks the one it consults is an invalid combination in Claude Managed Agents (beta), as is a consulted model below the minimum capability level. The rule is tested repeatedly: at agent save, at session creation, and at the start of every consultation. If a pairing is no longer valid at that last moment, only the consultation fails and the session carries on. Allowed combinations for the `advisor` setting, which Amazon Bedrock doesn't offer, come from the advisor tool's model compatibility table.